# Decision Guide: Add, Swap or Leave Your Java Dependency

Three common goals each affect the dependency list of an Anthropic Java SDK project in a different way. Find yours below.

**Goal: reach Claude through a cloud platform. Action: add.** Keep the base `anthropic-java` dependency and install the platform artifact next to it, at the same version. Every artifact is in the `com.anthropic` group:

| Platform | Artifact | Status |
|---|---|---|
| Microsoft Foundry | `anthropic-java-foundry` | |
| Amazon Bedrock | `anthropic-java-bedrock` | |
| Claude Platform on AWS | `anthropic-java-aws` | beta |
| Claude Models on Google Cloud (Google managed) | `anthropic-java-vertex` | |
| Claude Models on Google Cloud (Anthropic managed) | `anthropic-java-google-cloud` | beta |

For Foundry with Gradle:

```kotlin
implementation("com.anthropic:anthropic-java:3.27.0")
implementation("com.anthropic:anthropic-java-foundry:3.27.0")
```

**Goal: send requests through an HTTP client of your own. Action: swap.** Take `anthropic-java` out and put `anthropic-java-core` in its place. The core artifact holds the SDK logic and has no dependency on OkHttp, the library behind the default client. Two coding steps follow: write a class that implements the `HttpClient` interface, then construct `AnthropicClientImpl`, or `AnthropicClientAsyncImpl` for asynchronous use, with that class.

**Goal: process the build with ProGuard or R8. Action: leave it.** The SDK uses reflection, so these tools need keep rules. A configuration file containing them is published with `anthropic-java-core`, which `anthropic-java` already depends on. ProGuard and R8 should find and apply the rules automatically. If that does not happen in your build, copy the keep rules by hand.